What terms apply when a workspace uses your organization's own storage bucket with EFS? Use falls under your agreement with Anthropic, for instance the Service Specific Terms, the Commercial Terms of Service, and the Internal use only terms. The release status matters too: EFS, whose full name is Enterprise Frontier Safeguards, is still a beta.